Developers looking for sample code for a Zoom meeting bot are pointed to two repositories by the Zoom plugin's meeting-bots guide in anthropics/knowledge-work-plugins. One, labelled traditional, covers raw recording (github.com/zoom/meetingsdk-linux-raw-recording-sample); the other, labelled modern, is headless (github.com/zoom/meetingsdk-headless-linux-sample). A bot that should stay invisible has an alternative in RTMS, short for Real-time Media Streams. The platform the guide recommends for bots is the Meeting SDK for Linux.